**The `.claude` directory**

The `.claude` directory is where Claude Code reads project-scoped configuration. It holds five kinds of configuration: settings, hooks, skills, subagents, and rules. A project keeps its `.claude/` directory at the project root. Your user-level defaults live in a separate directory of the same name, at `~/.claude/`.